An application security engineer at an online retailer wants to check one of her team's repositories for flaws, and she needs to know how to begin and what the results will contain.

With Claude Security, Anthropic's codebase scanner for Claude Enterprise customers, the first step belongs to an administrator: an Enterprise admin enables Claude Security in the admin console. After that, the engineer goes to claude.ai/security and selects a repository to scan with Claude Mythos 5.

Claude Mythos 5 scans the codebase for vulnerabilities, and each finding comes back with a set of details. There is a CWE (Common Weakness Enumeration) category, a confidence rating, a severity rating and a suggested fix. Anthropic described this workflow on August 21, 2026, when Claude Security was in public beta.